Output File and Debug Information Format are two Visual Studio settings that the Zoom plugin's deployment guide specifies for a Zoom Windows Meeting SDK app. Output File, found under Linker → General, takes whatever location the developer wants for the `.exe`. Debug Information Format, found under C/C++, is set to `None`, and the guide gives that value for Release builds. The plugin is published in Anthropic's knowledge-work-plugins GitHub repository.